Wanting several Claude Code tasks going at once, or wanting a task done in a repository that isn't cloned on your computer, points to a cloud session. The work happens in a cloud VM that makes its own fresh clone, so you set nothing up locally, and you can steer it from any device. GitHub is needed for cloning in Anthropic-hosted environments and for creating pull requests. The option is open to Enterprise users with premium seats or Chat + Claude Code seats, and to people on Pro, Max, Ultra, or Team plans.